# Code review: a report script for Claude Code cloud sessions

A teammate submitted this Bash script for Claude to run in a Claude Code cloud session (a feature of Pro, Max, Ultra, and Team plans and of Enterprise seats that include Claude Code). `./publish-report` is the team's own tool, and the environment sets no GitHub token.

```bash
echo "Run: https://claude.ai/code/${CLAUDE_CODE_REMOTE_SESSION_ID}" >> report.md
./publish-report --token "$GITHUB_TOKEN" report.md
```

**Line 1: good idea, wrong prefix.** Reading `CLAUDE_CODE_REMOTE_SESSION_ID` is the right way for a session to learn its own ID, and a link to the claude.ai transcript lets a reviewer open the run that generated the report. The raw value starts with `cse_`, though, and the URL needs `session_`. Convert it:

```bash
echo "Run: https://claude.ai/code/${CLAUDE_CODE_REMOTE_SESSION_ID/#cse_/session_}" >> report.md
```

**Line 2: this may not be a token.** With `GH_TOKEN` and `GITHUB_TOKEN` both unset and the GitHub proxy authenticating the session, each variable reads `proxy-injected`. The proxy inserts the real credentials only as requests go out to GitHub, so the script hands its tool a placeholder and not a usable token. Confirm by asking Claude to run `echo $GH_TOKEN`.

**Two possible fixes.**

1. Do the GitHub work with `gh api`. For attached repositories it succeeds without a token of your own, and the credential appears in neither the environment configuration nor the session VM.
2. Add `GITHUB_TOKEN` in the environment settings. It passes into the container unchanged, so the script and the `gh` CLI use it as is. It is then an ordinary environment variable, readable by anyone who uses that environment.

The first fix is preferable if `gh api` can replace the tool's GitHub step.